Fidelity and repeatability decide how an eval reaches a Claude-powered app. The path should resemble production as closely as possible, yet running it once per case, N times consecutively, must be safe. An app with harmless repeated calls can be invoked as is, while one with side effects needs test accounts or mocks. The claude-api skill's three matching options are the real entry point, the real prod API or endpoint under test or mock user IDs, and a thin test-mode wrapper.